**Three independent lookups, made one after another**

An agent on the Claude API needs prices from three stores, and the calls happen in sequence when they could be made in parallel. Inspect how the application returned earlier tool outputs. If each output went back in its own turn, the history's format is the likely reason. Collect the outputs and return them together, so that a single user message contains all of the `tool_result` blocks.